**Compact or immersive: how connector apps show up in Claude**

A summary, a confirmation or a quick action from an interactive connector (one that displays a live app in a Claude chat) fits in a small component embedded in the conversation, known as an inline card. More complex work, like editing a document or exploring a data visualization, gets an immersive interface in which the composer stays usable for talking with Claude. That second format is called fullscreen view.